**Extended batch output ends with Claude Opus 5.5**

Extended batch output is the higher output limit for batch requests that Claude Opus 5.5 grants through the beta header `output-300k-2026-03-24`. Claude Opus 5.6 doesn't offer it, and the header has no effect on that model. A request whose `max_tokens` (`maxTokens` in Java and PHP, `MaxTokens` in C# and Go) exceeds the standard limit returns an error. Applications that send the header should hold batch output inside the standard limit.